**What the commercial-legal plugin maintains**

The commercial-legal plugin in Anthropic's claude-for-legal repository keeps four records, as its setup orientation describes them. These are a practice profile holding playbook positions for the team's side and an escalation matrix, a renewal register with cancel-by dates, a deviation log, and a playbook proposal queue. The plugin runs NDAs, vendor agreements, SaaS subscriptions and renewals against the team's playbook and escalation matrix.